**Dedicated specialist agents**

A specialist in a Claude Managed Agents (beta) multiagent session is an agent built for one kind of sub-task. It has its own model, a narrow `system` prompt and only the tools it needs. Specialists fit when sub-tasks call for different skills, such as concurrency review and test writing. The coordinator rosters them by ID next to `self`, the entry for copies of itself. In this Python fragment of the `multiagent` block, both agents were created earlier:

```python
"subagents": {"type": "enabled",
              "predefined_agents": [reviewer.id, test_writer.id, {"type": "self"}]}
```